`aws_region`, `aws_account_id` and `workspace_id` accompany `platform = "aws"` when the Anthropic Terraform provider (beta) targets Claude Platform on AWS:

```hcl
provider "anthropic" {
  platform       = "aws"
  aws_region     = var.aws_region
  aws_account_id = var.aws_account_id
  workspace_id   = var.workspace_id
}
```

For Claude Models on Google Cloud (Anthropic managed), the block takes `platform = "google_cloud"`, `google_cloud_project` and `workspace_id`. On both platforms the provider authenticates with the cloud's own credentials instead of Claude API credentials, refuses `profile` and `organization_id`, and offers fewer resources.